**Q: A tutorial I'm following tells me to use ultraplan in Claude Code, but I can't find it anywhere. Is there a setting I missed?**

You haven't missed a setting. The ultraplan feature was removed in Claude Code 2.1.222, which was released on August 4, 2026, so instructions that depend on it describe an earlier version of Claude Code. Check which version you have installed:

```
claude --version
```

If the number is 2.1.222 or higher, your installation includes that removal, which explains why the tutorial's steps lead nowhere. Don't confuse ultraplan with the similarly named `/code-review ultra`, which is the form of the `/code-review` command that runs a deep cloud review.